**Optional features and plugin families in Claude Code**

Modular functionality, optional features and plugin families can share one Claude Code plugin. The core functionality goes in `core/`, and every optional extension gets a folder under `extensions/` holding separate `commands/` and `agents/` directories. Only one `.claude-plugin/plugin.json` manifest covers the whole structure. The plugin-structure skill, part of the plugin-dev plugin in anthropics/claude-plugins-official, recommends this nesting for such cases under the name "Plugin Within Plugin".